Claude Code ZDR (zero data retention) is compatible with customer-managed encryption keys (CMEK) on Claude Enterprise: one organization can have both in use together. This compatibility belongs to Claude Enterprise and doesn't carry over to the older arrangement on Claude Platform. There, CMEK and legacy zero data retention (Legacy ZDR) are mutually exclusive within a workspace, so check which product you are on before assuming the combination works.